Declaring `browser_toolset_20260801` once in `tools` hands Claude a set of member tools, the individual browser actions, among them `navigate`, `read_page`, `left_click`, `type` and `screenshot`. The Claude API entry has no `name`, and the request needs no beta header. Four members are off by default: `javascript_exec`, `file_upload`, `read_console` and `read_network`. The tool runs on Claude Opus 4.8 and later, Sonnet 5 and later, Haiku 5.5, and Fable and Mythos models, and not in Managed Agents.

```json
{"tools": [{"type": "browser_toolset_20260801"}]}
```